While wiring invoices into an accounting agent, Kofi reaches a field that asks what kind of thing he is attaching to the session. His invoices are PDFs, so he types `"pdf"` and plans a lookup table that maps extensions to values.

He can drop the table. On the Claude API's Add Session Resource endpoint, the beta Managed Agents call `POST /v1/sessions/{session_id}/resources`, the body parameter `type` is required and takes the value `"file"`. Anthropic's own example attaches a file at the path `/uploads/receipt.pdf` and still sends `"file"`:

```json
{
  "file_id": "file_011CNha8iCJcU1wXNR6q4V8w",
  "type": "file",
  "mount_path": "/uploads/receipt.pdf"
}
```

Kofi hard-codes `"type": "file"` in every request. What varies is `file_id`, the ID of a previously uploaded file, and the optional `mount_path`, the file's location in the container.